Claude declined to answer in a construction company's Slack channel because subcontractors were in it as guests. Site manager Rob forwarded the refusal to his Slack admin, who hunted for the option it quoted and found nothing by that name.

Two details in this Claude Tag message cause the confusion. First, it refers to "Allow Claude to work in channels with guests" under Advanced, but the admin console labels the setting **How should Claude work in channels with guests**. Second, the role it names is a claude.ai organization owner, not a Slack admin, so Rob sent it to the wrong person.

"Claude Tag settings" in the message is a link to the right admin page, `claude.ai/admin-settings/claude-tag`. There, the owner opens the **Channels** tab under **Claude's access**, selects the channel, its workspace or **Slack**, and finds the setting on the **Advanced** tab.